Some disabled Claude API keys can be restored only by going to the Console, with no route through the Enable API Key endpoint (`POST /v1/organizations/api_keys/{api_key_id}/enable`, beta organization API). A script that re-enables an organization's disabled keys with that endpoint has to leave these keys for someone to turn on in the Console. The keys in question are Admin API keys.